**Does a two-surface agent need its own dispatcher?**

A craft brewery's developer wants Claude to read keg orders from a distributor's website and key them into a desktop brewing program. He has sketched a switch statement that guesses, from each action's name, whether it belongs to the browser or the desktop.

The guessing is unnecessary. With the browser and computer toolsets, in beta in Anthropic's Python and TypeScript SDKs, every call Claude makes carries a `toolset_name` field whose value is either `browser` or `computer`. The tool runner, the SDK helper that runs the agentic loop, reads that field and hands the call to the instance that matches.

He therefore builds one instance of each toolset from his own driver classes and lists both in a single `tools` array: `tools=[browser, desktop]` in Python, or `tools: [browser, desktop]` in TypeScript. A model such as `claude-opus-5-6` can then use both in the same run.